**Billing refresh rules and where they stop applying**

The refresh rules given in the Claude Platform guides "OAuth endpoints and parameters" and "Refresh the OAuth tokens" cover billing connections only. They don't govern signing in with Claude, which is a Beta Service. Sign-in has a separate set of refresh rules that replaces them, covering token replacement, retries, the effect of a new sign-in, and narrower `scope` values on a refresh.